Requirements alignment, approach review and experimental findings on how to organize Model Context Protocol primitives are taken up once a week. The venue is the discussion meeting run by the MCP Progressive Disclosure Working Group. The weekly frequency is set, but no duration has been settled for the meeting, which is listed as TBD (to be determined).